**Models missing from the Bedrock browser use list**

Claude Opus 5.6, Sonnet 5.6, Fable 5.2, and Mythos 5.2 support browser control on the Claude API but aren't listed for it on Amazon Bedrock, as distinct from Amazon Bedrock (bedrock-runtime). Ten models are listed there for Messages API requests: Claude Haiku 5.5; Sonnet 5.5 and 5; Opus 5.5, 5, and 4.8; Fable 5.1 and 5; and Mythos 5.1 and 5. A developer picks from these ten when declaring the browser use tool, `browser_toolset_20260801`, on that platform.